Giving an agent only the credentials that its task requires, and keeping secrets and sensitive files away from its sandbox, limits what can be sent to outside hosts. In Claude Managed Agents (beta), these precautions apply when the cloud environment lets code reach almost any host on the internet, since files, tool outputs, credentials and secrets in the sandbox can all be sent out. The networking mode that permits this is `unrestricted`.